# Code review: options for a Claude Agent SDK script on a developer laptop

The pull request adds a Python agent that finds files with a single grep and moves them into a new folder of the project.

```python
options = ClaudeAgentOptions(
    allowed_tools=["Read", "Glob", "Grep"],
    permission_mode="bypassPermissions",
    effort="max",
)
```

**Comment 1, on `permission_mode`.** The allowed tools list doesn't restrict anything here. `"bypassPermissions"` runs tool calls without asking, including calls to tools that aren't listed, and only a few calls still reach the `canUseTool` approval callback. It is reserved for CI, containers or other isolated environments where the agent can't affect systems that matter, and a laptop isn't one. If this script later moves into a container with that mode, it needs a non-root user on Linux or macOS, or it fails at startup.

**Comment 2, on the replacement.** For an agent that edits files on a dev machine, `"acceptEdits"` is the fit, provided we trust Claude's edits and want quick iteration. Inside the working directories it auto-approves file edits and common filesystem commands such as `mkdir`, `touch`, `mv` and `cp`. Any other Bash command follows the default rules. Should the agent grow into something autonomous that still needs safety guardrails, consider `"auto"`, where a model classifier reviews actions like shell commands and network requests and allows or blocks each one it reviews.

**Comment 3, on `effort`.** This option sets reasoning depth. A simple, well-scoped job like this one should use a lower level to reduce cost and latency.

```python
options = ClaudeAgentOptions(
    allowed_tools=["Read", "Glob", "Grep"],
    permission_mode="acceptEdits",
    effort="low",
)
```